Keeping a reminder in view across a client-side tool loop means appending it again at each step where it matters. In the Claude Messages API, the spot is right after the `user` message delivering `tool_result` blocks. This is the main purpose of the turn-scoped system message, a beta feature requiring the `mid-conversation-system-clear-at-2026-08-21` header. On Claude Sonnet 5.5, reminders after every result might be ignored, so space them out.

```json
[
  {
    "role": "user",
    "content": [{ "type": "tool_result", "tool_use_id": "toolu_01", "content": "..." }]
  },
  {
    "role": "system",
    "clear_at": "next_user_message",
    "content": "Request independent reads in one turn."
  }
]
```